A developer who wants a background run of many agents to start in Claude Managed Agents (beta) has no separate API call to make. Two levers exist: the agent's system prompt, which can say when a run is appropriate, and the `user.message` that describes the work in a normally created session, which can request a run directly. The decision to start still belongs to the agent. This is how dynamic workflows operate, turned on through `workflows` in a `multiagent` block of type `multiagent_20261001` (unavailable on Amazon Bedrock).